If brute-force data for n=3..8 fit n+c√n instead of cn, the underlying structure has √n-sized blocks, which is why deep-mode agents should compute those cases before building a theory. Solvers working by pure reasoning should ask whether gaps can be spread out rather than clustered, or whether the extremal sequence is neither constant nor linear. The symmetric choice (diagonal, identity, "natural" option) is frequently the worst case when the answer contains √n or log n, according to the solver heuristics of Anthropic's math-olympiad plugin.